`POST /v1/environments/{id}/archive` archives a Claude Managed Agents (beta) environment, the container template that sessions reference. An archived environment is read-only. Sessions already using it continue, while new sessions can no longer reference it. Archived is a terminal state: no unarchive operation exists.

```
POST /v1/environments/{id}/archive
```